# Worked example: a missing colon in `primes.py`

A developer gives `claude-opus-5-6` the text editor tool through the Claude Messages API. The tool, named `str_replace_based_edit_tool`, lets Claude request file operations that the developer's application carries out. The prompt reads: "There's a syntax error in my primes.py file. Can you help me fix it?"

In this exchange Claude Opus 5.6 (`claude-opus-5-6`) begins by reading. Its reply ends with `stop_reason: "tool_use"`, and the content is a short text block followed by the call:

```json
{
  "type": "tool_use",
  "id": "toolu_01AbCdEfGhIjKlMnOpQrStU",
  "name": "str_replace_based_edit_tool",
  "input": {
    "command": "view",
    "path": "primes.py"
  }
}
```

The application returns the file, in which line 19 is a `for` statement with no closing colon:

```
18:     primes = []
19:     for num in range(2, limit + 1)
20:         if is_prime(num):
```

The second call uses `str_replace`, the command meant for precise edits. It names the file to modify in `path`, the text to remove in `old_str`, and the text that takes its place in `new_str`:

```json
{
  "type": "tool_use",
  "id": "toolu_01PqRsTuVwXyZAbCdEfGh",
  "name": "str_replace_based_edit_tool",
  "input": {
    "command": "str_replace",
    "path": "primes.py",
    "old_str": "    for num in range(2, limit + 1)",
    "new_str": "    for num in range(2, limit + 1):"
  }
}
```

The two strings differ only by the final colon. The four leading spaces in `old_str` are the same four spaces that indent the line in the file. This matters because the match must be exact, whitespace and indentation included. The application then performs the replacement and reports the result to Claude.